Statement lines that remain unreconciled on a bank account or card programme in Arfiti can be settled from Claude, one account or programme at a time. Settling a line may mean confirming it as a payment-batch line or posting a bank entry or payment through submit, and the work runs through the MCP tools. The Arfiti plugin handles this with its arfiti-bank-statement-lines skill.